**I'm trying to add the Financial Services plugins in Claude and can't find "Browse Anthropic sources." What am I missing?**

Check your plan. On a Team or Enterprise plan, Claude doesn't show **Browse Anthropic sources**. An admin adds Financial Services for the whole organization instead, from **Organization settings > Plugins & skills**, so ask your admin.

Where the option is shown, you add the marketplace (the catalog holding Anthropic's open-source financial services plugins) yourself:

1. Open Claude and go to **Customize > Plugins > Add > Add marketplace**.
2. Select **Browse Anthropic sources**.
3. Select **Add** next to **Financial Services**.
4. Select **Done**.

With the marketplace in place, its plugins are available for you to add.